**`traceparent` and Message Batch tracing**

The `traceparent` header on a Message Batch's create request controls whether the Claude API emits tracing spans for that batch's requests. According to the December 10, 2026 release notes, the API emitted `anthropic.messages.create` spans for batch requests as it processed them, and a create request whose `traceparent` had the sampled flag off turned those spans off for that batch. Two points matter before you leave them on: a large batch can send many spans, and with the Full content setting the spans include prompts and replies.